Two or three short follow-up questions, added to the end of an answer that a user may act on, can help that user check key facts, probe assumptions and spot missing context. Anthropic wrote a Claude skill to produce them, with the requirements that every question refer to something specific in the answer and that the set appear no more than once in a conversation. Claude is told to invoke the skill before finalizing its reply and to add the questions only if they apply. The skill is called discernment-nudge, and its file is `skills/discernment-nudge/SKILL.md` in the anthropics/skills repository on GitHub.